**Writing a small Python wrapper around Claude Managed Agents. Do I need separate send functions for messages and for outcomes?**

One is enough. Both kinds of event travel through `client.beta.sessions.events.send(session_id=session.id, events=[...])`. The `events` argument is a list of dicts, and the `type` key in each dict says whether it is a `user.message` or a `user.define_outcome`.

```python
def kick_off(client, session, event):
    client.beta.sessions.events.send(
        session_id=session.id,
        events=[event],
    )

kick_off(client, session, {
    "type": "user.message",
    "content": [{"type": "text", "text": "Review the auth module"}],
})
```

For a job with a single checkable deliverable, pass a `user.define_outcome` dict with `description` and `rubric` instead. Have the wrapper accept exactly one kickoff event, since a session should be started with one type or the other and never both.